**When Claude checks my terminal and tabs in VS Code, what exactly does it get?**

Two tools in the Claude Code VS Code extension (version 2.1.339 or later) supply that information.

`mcp__claude-vscode__getTerminalCommands` gives Claude recent commands that were started in a workspace folder, in terminals that are still open. It includes their exit codes and the end of their output. That output can contain secrets, and the extension's masking of likely secrets can miss some.

`mcp__claude-vscode__getOpenEditors` gives Claude the paths of the workspace files in your editor tabs, the line numbers in view, and which files have unsaved changes.

Those same names go in permission rules: an `ask` rule makes Claude ask first, and a `deny` rule turns the tool off.